Five steps take a web app from nothing to an embedded Zoom meeting with Meeting SDK Component View. Work starts on the server, with an endpoint that generates signatures. The browser then creates a single `ZoomMtgEmbedded` client instance and initializes it with a real DOM container. Joining uses the signature from the backend together with the meeting credentials, and errors from join or init are handled explicitly in UI state. The partner-built Zoom plugin for Claude calls this the minimal flow in its "Custom Meeting UI (Web)" guide.